**When Claude drafts the "What to Expect" note for a prospect, where do the contact person and the timeline come from? I'd hate for it to promise a date I never agreed to.**

Both come from you, the advisor. In Anthropic's Claude for Financial Advisors plugin, the prospect-intake skill's "What to Expect" template ends with a section called "Who You'll Hear From, and When," which names a point of contact and gives a timeline. Each placeholder carries an instruction telling Claude to ask the advisor and not to make up a value:

```markdown
**Point of contact:** [name — ask the advisor, don't invent] · **Timeline:** [advisor-provided timeframe — ask the advisor, don't invent]
```

The contact's name and the timeframe are therefore meant to be supplied by the advisor.